**Which fields in the transcript's `session` object can I trust to match the remote session list?**

`scheduled_task_id` has the same value on both Compliance API endpoints. Three fields do not carry over. In the envelope that sits beside `data` in a remote session messages response, these are always `null`:

- `user.email_address`
- `started_by_user`
- `claude_project_id`

Those nulls come from the endpoint and say nothing about the session. A session can belong to a project and still show `"claude_project_id": null` in its transcript response.

Get the real values from `GET /v1/compliance/apps/sessions/remote` and match the entries on the session `id`. If you merge the two records, don't let the envelope's nulls overwrite what the list gave you. Both endpoints are for Claude Enterprise organizations and need the `read:compliance_user_data` scope.